A React developer on a customer-interview tool wants one reusable box that shows a single person's camera and tidies up when it leaves the screen. The Zoom plugin for Claude includes a video-rendering guide for the Zoom Video SDK for Web with a `VideoTile` component for this. It accepts `userId`, `stream` and an optional `quality` that defaults to `VideoQuality.Video_360P`. Inside `useEffect` it awaits the attach call, and a `mounted` flag guards the DOM work:

```typescript
const element = await stream.attachVideo(userId, quality);
if (mounted && containerRef.current) {
  containerRef.current.innerHTML = '';
  containerRef.current.appendChild(element);
  setIsAttached(true);
}
```

The effect's cleanup sets `mounted = false` and, if `isAttached` is true, calls `stream.detachVideo(userId).catch(console.error)`. The container is a `div` held in `containerRef`.